`allowedEgressHosts` does two jobs in Claude Desktop Code sessions. Besides producing the network sandbox for shell commands, it generates `WebFetch` allow rules covering the same hosts, leaving out any entries that open a host to Web Fetch alone. These generated rules only allow; they do not block hosts that are absent from the list.